**Glossary: the vocabulary of Claude Enterprise spend limits**

These terms appear in responses from the Spend Limits API, which serves Claude Enterprise organizations and is not available to Claude Platform (Claude Console) organizations.

**Period.** The recurring window in which a limit is enforced and after which spend starts over. `monthly` is the one supported value, and the reset happens at 00:00 UTC on the first day of each calendar month. Client code should treat `period` as an open set.

**Spend limit identity.** A limit is named by two values together: its `scope` and its `period`.

**Effective row.** One member's entry from `GET /v1/organizations/spend_limits/effective`. Besides the amount, it holds `currency`, `period`, a `spend_limit_id` such as `spl_01XyZaBcDeFgHiJkLmNoPq`, and an `actor`.

**Actor.** The person described by the row: an object of type `user_actor` with `user_id`, `name`, `email_address` and a `deleted` flag.

**Scope and source.** On an effective row, `scope` says who the row is about and `source` says which hierarchy level supplied the limit. They need not match. With `scope` `{"type": "user", "user_id": "user_01AbCdEfGh"}` and `source` `{"type": "seat_tier", "seat_tier": "enterprise_standard"}`, the member inherits a seat-tier limit.

**Period-to-date spend.** The `period_to_date_spend` field, which accumulates from the start of the current period. When the spend reading is temporarily unavailable it might show `"0"`, so it is informational and not transactional.

**Configured row.** The object returned by `GET /v1/organizations/spend_limits/{id}`. A `null` `amount` here says only that no numeric limit has been set. It does not establish that anyone is unlimited; the member's effective row tells unlimited apart from included-usage-only.